**My plan after setup added a CA to our Helm MCP tunnel (Claude Enterprise): restart the deployment, then check certificates. Reasonable?**

Reverse it. The restart should happen only after OpenSSL 3 confirms that the stored certificate authority (CA) signed the stored server certificate. Export the CA first, which overwrites any `ca.crt` in the current directory, and let `&&` gate the rollout:

```bash
kubectl -n mcp-tunnel get secret mcp-tunnel -o jsonpath='{.data.ca\.crt}' | base64 -d > ca.crt
kubectl -n mcp-tunnel get secret mcp-tunnel -o jsonpath='{.data.tls\.crt}' | base64 -d |
  openssl verify -no-CApath -no-CAstore -CAfile ca.crt &&
  kubectl -n mcp-tunnel rollout restart deployment/mcp-tunnel &&
  kubectl -n mcp-tunnel rollout status deployment/mcp-tunnel
```

The rollout restart is what makes the tunnel serve the new certificate. If verification doesn't print `OK`, the restart is skipped, and you revoke nothing. Swap in your install name if it isn't `mcp-tunnel`.